**Case study: an unfamiliar host in the firewall log of a self-hosted Claude Managed Agents deployment**

An operator of self-hosted Claude Managed Agents compared the firewall log against the hosts that her deployment used for the server's destinations and found connections to a package registry that she hadn't recorded. Comparing the log with those known hosts and looking for any other host is the way to check the server's traffic.

She first went through the server's core destinations. These are the inference provider that answers model calls, the server's database, the services that issue the credential for model calls when that credential comes from a service, and a cloud provider's model-listing service when the provider lists models on a separate service. The registry matched none of them.

Next she reviewed the destinations that exist only when configured: an OpenTelemetry collector, the identity providers listed for single sign-on, a secret manager or key management service together with the services that issue the server's credential for it, and any other service that the server is configured to call. Her deployment had a collector and a secret manager, both already recorded. The registry was also not among the MCP, Git, or OAuth hosts that she had allowed.

The source address settled it. The connections came from a container running a worker, which is the program that takes work from the server and runs the agent's shell and file tools. An agent had run an install command. The server's destination list doesn't apply to workers: a worker has whatever network access you allow its container, VM, or other sandbox, and each command that an agent runs through it has the same access. To stop those connections, she restricted the container's network access.